Spending $60 USD of a $100 USD Claude Max credit leaves $40 USD that expires when the billing cycle ends and doesn't carry into the next one. The following credit shows up shortly after the plan payment has been processed. Paying for a year at once doesn't stretch the window, because annual plans receive their credits monthly and lose unused ones monthly. This is the timing and no-rollover rule for the Claude API credits included with Max, Ultra, and Team plans.